**`tool_decision` events for declined Microsoft 365 calls**

A `tool_decision` event with `decision` set to `reject` is how Claude Desktop on 3P records a tool call to the local Microsoft 365 connector that the user declines. The event appears in the session's telemetry. Such a call generates no `builtin_m365_call` event, the audit record that the app sends to the OTLP collector for each approved connector call.